**Q: On Linux, I deny a tree with an srt pattern ending in `/**` and add an `allowRead` for a subfolder. I expect the subfolder's existing files to be readable again. Correct?**

Not for the existing files. Anthropic Sandbox Runtime (srt) hides the denied directory behind a tmpfs mount and does bind the `allowRead` path back over it. However, each entry beneath that path which the deny pattern matches keeps its own mask. A `/**` pattern matches every entry there, so only things created beneath the `allowRead` path later are readable. A related rule applies to any bind-back: an `allowRead` or `allowWrite` path is restored over a denied directory only at its real location, so no directory appears under a second name inside the sandbox.